**Worked example: one Team member, two MCP servers**

Consider a developer on a Team plan who signs in to Claude Code with /login. She uses two MCP servers that offer skills through Skills over MCP, the beta announced on November 24, 2026, that lets servers deliver skills alongside tools. One server is a connector belonging to her organization. The other she added herself, directly in Claude Code.

**Starting point.** Skills over MCP is off for her. An Owner has to turn on two switches: the existing Skills switch, and the Skills over MCP switch located in admin settings under Connectors.

**After the Owner acts.** The Skills over MCP switch applies only to the organization's connectors, so it covers her first server and leaves out the second. Skills from the server she added work on her Team plan only if managed settings turn them on for members who sign in with /login.

**First load in auto mode.** Auto mode is Claude Code's default. In it, the connector's skill can load without asking her, unless an ask rule or the connector's Ask setting applies. Bypass mode behaves the same way.

**The server updates the skill.** In auto or bypass mode, the changed skill can again load without asking, subject to the same exceptions.

**The same events in another mode.** Had she been working in any mode other than auto or bypass, she would have needed to approve the skill before it first loaded, and to approve it a second time when the new version arrived.